**I remember a deny rule for `deploy` missing a nested skill that showed up as `apps/web:deploy`. Do I still need a separate rule for each name a skill goes by?**

Not for those cases. The gap you remember existed before Claude Code v2.1.260, when a deny rule naming only the unqualified name didn't block a nested skill listed under its qualified name. From v2.1.260 on, `Skill(deploy)` as a deny rule also blocks the nested skill listed as `apps/web:deploy`.

Aliases are covered as well. A deny rule that names an alias blocks the skill behind it, so `Skill(review)` stops the bundled `/code-review` skill through its `/review` alias.